# Misconceptions about cost and reporting in Claude in Academy

Claude in Academy is a setting for Team and Enterprise organizations that determines whether their users have Claude available during Claude Academy courses. Five mistaken beliefs are corrected below.

**"It's a paid add-on that needs extra seats."**
There is no separate charge, and the seat count is untouched: the feature neither adds seats nor uses them up.

**"With no separate charge, questions are free of usage."**
A question in Claude Academy is treated like a chat message and counts toward the normal Claude usage of the person who asked it. For an organization on a usage-based Enterprise plan, that means the question is billed as usage in the same way chat is.

**"Spend limits ignore Academy."**
On Team and seat-based Enterprise plans, the monthly spend limits already in place apply when the organization has usage credits turned on.

**"The CSV download reveals what staff asked Claude."**
It doesn't, and neither do the other organization reports in Claude Academy. An admin sees which courses each user enrolled in and their status, an email address or Claude account ID for the user, and the dates on which the user enrolled, finished, and earned a badge.

**"Switching it off to avoid usage also ends training."**
An off setting blocks only the Claude features, which are Ask Claude, Chat with Claude, Visualize, Quiz me, and Knowledge checks. Users in the organization can go on signing in, working through courses, and earning completion badges.